**Where `CallError`, `StreamError` and `ErrorCode` live in Rust**

`StreamError` is returned by the Claude API Rust SDK when a stream fails after it has started, while `CallError` is returned when a call fails. Both types are found at the root of the `anthropic` crate. `ErrorCode`, used to test for one specific error cause, is in the `anthropic::error` module. When matching on these errors, the first arm that fits wins, so narrower patterns go above wider ones.

```rust
use anthropic::error::ErrorCode;
use anthropic::{CallError, StreamError};
```